Every placeholder in a practice profile should be a deliberate user choice to skip, not a question that scrolled past unanswered. To ensure this, setup for Anthropic's `product-legal` plugin (claude-for-legal repository) has Claude review the interview before writing the profile, name each question that was skipped or given a placeholder answer, and ask whether the user wants to fill any of them now. Writing begins only after the user replies. The ban on silent gaps in this configuration comes from the plugin's cold-start-interview skill.